**My role in the organization is admin, so I guess my `ant` token has admin powers by default. Correct?**

No. A plain `ant auth login` in the Anthropic CLI requests a default set of OAuth scopes, the permissions that a token carries, and privileged scopes such as `org:admin` are not in that set. A role that has the scope is a condition for the server to grant it, but you still have to ask for it explicitly at login. In `ant` 1.39.0 or later, the `--admin` flag requests `org:admin` for organization-administration endpoints, preferably on a dedicated profile.

To see what the active token carries, run:

```sh
ant auth status
```